The Analytics API gives programmatic access to Claude Cowork usage data, aggregated per day, and is available on the Enterprise plan only. Its per-user daily activity metrics for Claude Cowork are:

- distinct sessions started
- tool actions completed
- dispatch turns (autonomous background work, exclusive to Claude Cowork)
- messages sent
- skill invocations, total and distinct
- connector invocations, total and distinct